**From your environment to a tunnel setup: two cases**

A team on Kubernetes already has an OIDC identity provider in the cluster, so for an MCP tunnel on Claude Platform (research preview; MCP is the Model Context Protocol) it would pick the Anthropic Helm chart plus programmatic access through Workload Identity Federation. Cloud IAM and SPIFFE also qualify as providers. A developer testing locally, or running one host with no OIDC provider, would pick Docker Compose plus manual credentials. Target and authentication are chosen separately.